**Q: We want two people on every change across the org, our sandbox repo left out, and security involved whenever review rules change. What would that look like in Claude Approvals?**

Write two rules in the organization policy, the policy file in your `claude-config` repository:

```yaml
# .claude/approvals.yml, in claude-config
version: 1
mode: observe  # Remove this line to begin enforcement
rules:
  - purpose: "By default, a change takes two people."
    paths: ["org:**", "!org:sandbox/**"]
    verdict: { claude: comments, seats: 2 }
  - purpose: "A change to the review rules takes someone from security."
    paths: ["org:**/.claude/**", "org:**/REVIEW.md", "!org:sandbox/**"]
    nested: inherit
    verdict: { claude: comments, seats: [{ count: 1, from: [acme/security, "!pr/authors"] }] }
```

The first rule sets the default of two people everywhere except `sandbox`. The second asks for one person from `acme/security` on a change to `REVIEW.md` or under `.claude/`, and `"!pr/authors"` excludes the known authors. Because of `nested: inherit`, a pull request has to meet that rule along with a repository's own rules.